**Q: Need Σₖ Xₖ = O(1), but summing |Xₖ| only gives O(K). What does the math-olympiad plugin's verifier try before calling it too hard?**

It computes the mean of Xₖ over the varying parameter. This is Pattern 22, "Absolute-sum gives O(K); compute the mean first", in the plugin's verifier_patterns.md (Anthropic's claude-plugins-official repository).

Separate Xₖ into mean plus fluctuation. If orthogonality or equidistribution forces the mean to zero, you were never fighting K terms of size 1, but √K terms or better, and you should rewrite the target. In the pattern's example, Weyl equidistribution gives mean(Xₖ) = 0 exactly, so Σ Xₖ is a fluctuation sum, the target is Var = O(1), and "half the conjecture falls in one line."